**One set of conventions for all your Claude Code projects**

Suppose you want the same commit message format or personal code style in every repository on your machine. Claude Code supports this with global rule files, written exactly like the ones in a project's `.claude/rules/`. Add `paths:` frontmatter when a rule should load on demand for files that match it, or leave `paths:` out to have the rule load as the session starts. The directory for these machine-wide rules is `~/.claude/rules/`.